**Which event do I send to kill a Managed Agents workflow run? I tried `user.interrupt` and was going to try stopping its threads one by one.**

No client event ends a run. In Claude Managed Agents (dynamic workflows, beta), a run executes an agent-written program across session threads, and `user.interrupt` stops the agent's turn without ending any run. Going thread by thread fails as well: you can't stop a run's thread by its ID, nor archive one while the run is open.

Send a `user.message` asking the agent to stop its runs; a stopped run ends with `result` `{"type": "stopped"}`. Archiving the session can also end runs, though that request might return 400 while a run is open.